**I'm new to HIPAA work on the Claude API. Our organization has HIPAA readiness turned on, so how do I know which features I can send patient data through?**

Start with your signed Business Associate Agreement (BAA), which is the official source of truth for covered features. Before sending protected health information (PHI) through a feature, check it against the BAA and two more references. The HIPAA Implementation Guide at https://trust.anthropic.com/resources shows covered features and gives detailed configuration and compliance requirements. Anthropic's feature eligibility table shows whether each feature it lists is HIPAA-eligible. Also review the PHI handling guidelines, which restrict where PHI can appear. For example, PHI must stay out of JSON schema definitions for structured outputs or tools with `strict: true`. These checks apply whether you enabled readiness in the Claude Console or through sales.